An instructional coach reviewing a colleague's plan notices that the struggling group watches a video while the rest of the class does the lab. He wants a clear list of supports that look helpful but undercut learning. Rule R4 in the science reference of Anthropic's `k12-lesson-differentiation` skill names six failure modes for below-level scaffolds, which the skill tells Claude to avoid:

1. Pre-telling the explanation before students investigate.
2. Removing the investigation by giving a reading or video while other students investigate.
3. Simplifying the phenomenon, since all tiers observe the same one.
4. Keyword strategies, such as "Look for the word 'heat' — that means energy transfer."
5. Answer-revealing support stations.
6. Literacy-only scaffolding used as a substitute for science practice scaffolding.

The video plan is the second failure. R4's aim is to keep productive struggle through sensemaking and never route below-level students away from the investigation.